Step 2 of the `claude-for-msft-365-install` setup wizard, which configures the Claude Office add-in, is Azure admin consent. It is required only when `entra_sso=1`, the setting that has the add-in acquire the user's Entra ID token. That applies to Bedrock, where the Entra token serves as the STS web identity, and to per-user config delivered through extension attributes or a bootstrap endpoint. When consent is needed, the wizard reads and follows `${CLAUDE_PLUGIN_ROOT}/commands/consent.md`.